# Questions about Claude Code cross-session messaging

Cross-session messaging lets Claude send text from one of your Claude Code sessions to another. It needs v2.1.224 or later on macOS and Linux (Linux inside WSL 2 included) and v2.1.234 or later on native Windows.

**Does a message between two terminals on my laptop go through Anthropic servers?**
No. Same-machine messages use a per-session socket on macOS and Linux and a per-session named pipe on native Windows, and they never pass through Anthropic servers.

**When are the servers involved?**
They carry messages to a session on another of your machines, which receives them over its Remote Control connection, and messages to a cloud session, which receives them directly. Starting a conversation with a session on another of your machines takes v2.1.225 or later.

**My cloud session never wrote back. Did the message fail?**
It still arrived. A cloud session, whether or not it is on a self-hosted runner, can't use the `SendMessage` tool to answer a message from another machine, and a reply address on the message doesn't change that. Its response is in its transcript at claude.ai/code.

**What will I see when a message comes in?**
A dim one-line preview is added to the conversation and stays there, for example `› Message from @api-worker: Schema migration finished (ctrl+o to expand)`. It gives the sender's name and the message's first line, ending in `…` when the line is long.

**Does Claude read only that first line?**
Claude reads the whole message. The preview shortens your view alone, and expanding it has no effect on what Claude receives.